**The law-student flashcards skill and Anki**

The flashcards skill (`/law-student:flashcards`) in the law-student plugin of Anthropic's claude-for-legal repository states that it does not replace Anki. Its advice to a student with an existing routine is direct: "If you already have a flashcard habit, keep it." The skill describes its own role more narrowly, as something for moments when the student is in chat and wants to drill without switching apps.